Suppose a large contract review should survive a single agent's failure, double-check every result, and finish within an hour. With dynamic workflows in Claude Managed Agents (beta, not on Amazon Bedrock), where the agent writes a program that runs many agents, you state these wishes in plain language. Ask that a failed read be listed as not covered and reported when the run ends. Ask for one agent per contract plus a second reviewer on all of them, including those with no findings, with failed reviews redone. Ask for a one-hour time limit. All three are prompt instructions that guide the workflow run.